A volunteer who maintains the website of a community choir has embedded a video rehearsal room in the members' page, and everyone who clicks the button is told the join failed. She has no idea which of a dozen settings to inspect first.

The Zoom plugin, a partner-built Claude plugin for planning, building and debugging Zoom integrations, covers this case. It lives in the GitHub repository anthropics/knowledge-work-plugins, and its meeting-sdk skill includes a reference titled "Meeting SDK Signature Playbook". The playbook says that most Zoom Meeting SDK "join failed" issues reduce to signature generation or mismatched inputs. That gives her two places to start: the code that produces the signature, and the values that go with it, such as `meetingNumber`, `role` and, on Web Client View, `passWord`.